Confirming that a webhook really came from Zoom means recomputing its signature and matching it against the `x-zm-signature` header. The signed message joins `v0`, the value of `x-zm-request-timestamp` and `JSON.stringify(req.body)` with colons. Its HMAC-SHA256 hash, keyed with the webhook secret and written in hex, gets `v0=` in front before the comparison. A request lacking either header is rejected with false. The Zoom plugin's `webhook-server.md` example in anthropics/knowledge-work-plugins puts this logic in `verifySignature(req)`.

```javascript
const message = `v0:${timestamp}:${JSON.stringify(req.body)}`;
const computedSignature = `v0=${hashForVerify}`;
return signature === computedSignature;
```